Three things can happen to the OpenTelemetry export endpoint in an organization's Office agents monitoring settings. Saving one where none existed is recorded as `"set"`, swapping a saved one for a different value as `"changed"`, and removing it as `"cleared"`. Claude's compliance activity feed (`GET /v1/compliance/activities`) reports these values in `otlp_endpoint_change` on `org_office_agents_otlp_settings_updated` records, with `"unspecified"` as a fourth value. An update that left the endpoint alone has null there. The endpoint itself never appears in the record.